The pilot, in the claude-api skill's build-eval workflow, is a single trial of a new eval runner for a Claude app, on the full set if that is cheap and on a handful of inputs if not. What matters is the row the runner wrote, not just the number it printed. `model`, `usage`, the trace file and the guardrail fields the user picked must all be present and non-trivial, and the runner is fixed until one row is complete.